**Decision Guide: Which `/validate-data` Pitfall Applies to This Analysis?**

The `/validate-data` skill in Anthropic's knowledge-work-plugins repository (data plugin) reviews an analysis against a catalog of pitfalls that includes these seven: join explosion, survivorship bias, incomplete period comparison, denominator shifting, average of averages, timezone mismatches and selection bias in segmentation. Every entry pairs a description of the problem with a way to prevent it. The questions below lead to four of the entries.

**Does the query count entities through a join?**
If so, the risk is join explosion, in which multiplied rows inflate the result. Always check row counts after the join, and count with `COUNT(DISTINCT a.id)` instead of `COUNT(*)`, where `a` is the alias of the table whose entities are being counted.

**Is an overall figure built from averages that were already computed?**
If so, and the groups differ in size, averaging those averages gives a wrong answer. In the skill's illustration, averages of $50 for 100 users and $200 for 10 users yield $125 when simply averaged, while the correct weighted figure is $63.64. Go back to the raw data and aggregate from there; pre-aggregated averages should never be averaged.

**Does the dataset hold only what exists today?**
If deleted, churned or failed entities are missing, the analysis has survivorship bias. An analysis of "current users," for instance, says nothing about those who churned. The question to ask before concluding anything is "who is NOT in this dataset?"

**Do the dates come from more than one data source?**
If so, look for a timezone mismatch, such as UTC event timestamps combined with local-time user-facing dates, or daily rollups cut off at different times. Convert all timestamps to a single timezone before analysis, with UTC recommended, and document which one was used.